After a successful beta create-session call for Claude Managed Agents on Amazon Bedrock, the response describes the new session. Its identifier starts with `sesn_` (64 characters maximum) and its `type` is `"session"`. The caller that created it appears in `created_by`, or null if none was recorded, while a null `archived_at` means the session has not been archived. The response also carries `agent`, `budget`, `created_at`, `environment_id`, `metadata`, `outcome_evaluations`, `resource_arn` and `resources`. The name of this response type is `BetaManagedAgentsBedrockSession`.